Picture a draft Agent Skill that uses different words for the same thing from one paragraph to the next, offers only abstract examples, blurs its workflow into one long passage and mentions details that will go out of date. It fails four items that an author should verify before sharing it for use with Claude. The fixes are consistent terminology throughout, concrete examples, clearly stepped workflows, and removal of the time-sensitive material or its relocation to an "old patterns" section.